**I have usage credits on, so why does Claude look like it cut me off?**

*The warning about approaching my limit is still on screen even though I'm sure I've crossed it. I assumed that means credits didn't kick in.*

The lingering warning doesn't mean that. On a paid Claude plan with usage credits enabled, the message saying you're approaching your limit may still be visible at the moment your usage moves over to credits, Claude's pay-as-you-go pricing. It can give the impression you've been stopped, but your work continues. Send your next request, and once it goes through, the message changes to "Now using credits."